**Decision guide: choosing `ttlMs` and `cacheScope` for an MCP result**

A Model Context Protocol (MCP) server on protocol version 2026-07-28 sets two caching fields on cacheable results such as `ReadResourceResult` (for `resources/read`) and `ListResourceTemplatesResult` (for `resources/templates/list`). Both fields are inherited from `CacheableResult`. One answers "for how long" and the other answers "for whom."

**How long may the response be reused?** `ttlMs` is a hint, in milliseconds, for how long the client MAY cache the response before re-fetching. Its semantics are analogous to `max-age` in HTTP `Cache-Control`.

| Value | Effect on the client |
|---|---|
| `0` | The response SHOULD be considered immediately stale, and the client MAY re-fetch every time the result is needed. |
| Positive | The client SHOULD consider the result fresh for that many milliseconds after receiving the response. |

Choose `0` when the client should regard the response as stale on arrival. Choose a positive number, such as `60000` for one minute, when reuse for that period is acceptable.

**Who may be served from the cache?** `cacheScope` states the intended scope of the cached response, much as `Cache-Control: public` and `Cache-Control: private` do in HTTP.

- Choose `"public"` when the response contains no user-specific data. Any client or intermediary, such as a shared gateway or caching proxy, MAY then cache it and serve it across authorization contexts.
- Choose `"private"` otherwise. The response MAY be cached and reused only within the same authorization context, and caches MUST NOT be shared across contexts. A different access token, for instance, requires a different cache.

Both fields are required on these two result types, so the server makes both choices for each result.